Diners text a restaurant's reservation bot and expect a reply without much deliberation. Its Claude Sonnet 5.5 request turned off up-front thinking:

```json
{
  "model": "claude-sonnet-5-5",
  "max_tokens": 4096,
  "thinking": { "type": "between_tools" },
  "messages": [{ "role": "user", "content": "..." }]
}
```

Swapping only the model ID gets a 400 error, because Claude Opus 5.6 rejects `between_tools`. Three edits port the request. First, drop `thinking` or set its type to `"adaptive"`; thinking is on in both cases. Second, choose a lower effort level, the setting that controls how much the model thinks. Third, raise `max_tokens`, because thinking tokens count toward that limit and need room.

```json
{
  "model": "claude-opus-5-6",
  "max_tokens": 16000,
  "output_config": { "effort": "low" },
  "messages": [{ "role": "user", "content": "..." }]
}
```

Here the limit goes from 4096 to 16000, and `low` replaces the default effort of `medium`.